When speed matters most in Claude Code, as with a quick question, a formatting pass, a mechanical edit, or a run of rapid iterations, the model to pick through `/model` is Haiku. The limit is the size of the task. A refactor that touches 12 files will probably have to be done again if Haiku handles it, and large-scale refactors are better given to Opus.